**I assumed the Similarweb plugin for Claude was meant only for marketing teams. Is that right?**

No, the intended audience is broader than that. The Similarweb plugin's listing in the Claude marketplace names four groups of users: marketers, analysts, investors, and strategists. For any of them, the listing says, Similarweb "helps you turn competitive questions into answers instantly." It also claims that users get real-time insights without switching tools. An investor researching a company's website or a strategist comparing competitors is therefore as much a target user as a marketer, by the listing's own account.